An internal customer number like `cust-8f2a1c` doesn't attribute a Claude API request to anyone. Attribution relies on the ID that Anthropic returns when you create a user profile for the end customer, a value that starts with `uprof_`. Each call made on that customer's behalf has to carry the value, since a call that lacks it isn't tied to any end customer. On the Claude API, the place to put it is the `anthropic-user-profile-id` request header.